If updating a Claude Managed Agents session on Amazon Bedrock returns a 400 error naming the spend-ceiling field because the service does not support it, none of the changes were stored and repeating the same call will not fix it. A `null` value triggers the failure too, so this body is rejected in full, title included:

```json
{"title": "Claim 2291", "budget": null}
```

The fix is to drop `budget` from the beta Update Session request (`POST /anthropic/v1/sessions/{session_id}`) and resend it, which makes the remaining changes and leaves the existing budget untouched.